**Q: I assumed that when a subagent opens a pile of documents, all that text lands in the main agent's context too. So delegating the reading saves nothing, right?**

That isn't how it works in a Claude Managed Agents coordinator setup, which is part of the Managed Agents beta. A coordinator is an agent created with a `multiagent` config of type `"coordinator"` and a roster of specialist agents. Each subagent runs in its own context with only its own tools, and the material it reads stays there instead of entering the coordinator's context.

The subagent sends a report back through `send_to_parent`, which shows up in the session's events as `agent.thread_message_received`. You can therefore hand a high-volume reading task, such as searching a document library for the best matches, to a subagent without filling the coordinator's context with the documents.